**An annotated handover message for a lite pilot report**

Suppose a Claude app extracts line items from PDF invoices, and its eval is being built with the `/claude-api build-eval` workflow. The grader has scored five pilot cases, a small trial run used to approve the grading method. The report is the lite version of `report.html`. The message to the app's owner could read:

> Five graded cases are in `report.html`. Each row links to its trace file, so please open two or three and read the exchange. The paths to the five input PDFs are listed below. Would you have scored any of these differently? Is something you care about going unmeasured, or is something penalized that you don't mind?

**Why it points to a file.** The owner reviews the pilot in the report and compares each grade with their own judgment. A recap in chat is no replacement.

**Why it mentions traces.** A trace is the recorded exchange for one case. In the lite report, the link on each per-case row is how a reviewer reaches it.

**Why it lists PDF paths.** Artifacts include input PDFs and images, generated HTML, SVG or plots, and files the model wrote. With the lite report their paths go in the handover message, and they must be available before sign-off is requested. An owner who has not seen the invoice cannot say whether its extraction was graded fairly.

**Why it asks these questions.** They probe three mismatches: a score the owner disputes, a quality the grader misses, and a penalty the owner considers unnecessary. If the owner would have scored even one invoice differently, the rubric is revised and a fresh batch is shown. That cycle continues until owner and grader agree, and the final version needs an explicit yes.